**Q: What does the mcp-builder Python guide's error helper do with timeouts, or with exceptions that aren't HTTP status failures at all?**

It has a branch for each. `_handle_api_error` is the shared function that formats errors for all tools in the Python MCP server guide of Anthropic's mcp-builder skill (anthropics/skills repository). After its checks on HTTP status codes, it ends like this:

```python
    elif isinstance(e, httpx.TimeoutException):
        return "Error: Request timed out. Please try again."
    return f"Error: Unexpected error occurred: {type(e).__name__}"
```

An `httpx.TimeoutException` produces "Error: Request timed out. Please try again." Any other exception falls through to the last line, which returns "Error: Unexpected error occurred:" followed by the name of the exception's type, taken from `type(e).__name__`.